A hospital nurse works rotating shifts, so his free hours change from week to week. He wants a golf lesson before a family outing, and he needs to know what different instructors offer and who has an opening on his one day off.

The PGA – Play Golf app for Claude, listed in the Claude marketplace, covers each part of that errand. It is used to compare coach offerings, to view the coaches' availability, and to book a lesson that fits the user's schedule. For the nurse, that means weighing the offerings against each other, checking which coach is free on his day off, and reserving the lesson through the same app. The coaching comes from PGA of America Golf Professionals, and the app is added with the listing's "Add to Claude" button.